When cached messages start missing the prompt cache in a Claude API conversation, compare the `thinking` parameter across the requests. Suppose one request sends `{"type": "adaptive"}` and the next sends `{"type": "disabled"}` on a model that accepts that value. The messages cached before the switch will miss, and the cause is the change of thinking type between requests.